**Which non-private ranges does `gatewayInternalNetworks` reject? We use 240.x internally.**

Blocks inside `240.0.0.0/4` are allowed, since some large networks use that space as internal unicast. The `gatewayInternalNetworks` managed setting (Claude Code v2.1.268 or later) lets `/login` accept a Claude apps gateway in IPv4 space your organization owns. Besides private address space, a block can't overlap space that is never an organization's network:

- `198.18.0.0/15` and `192.0.0.0/24`, which VPN and NAT64 clients hold as local addresses
- the documentation ranges `192.0.2.0/24`, `198.51.100.0/24`, and `203.0.113.0/24`
- the reserved ranges `0.0.0.0/8` and `192.88.99.0/24`
- multicast `224.0.0.0/4`

If an entry overlaps one of these, Claude Code refuses new gateway sign-ins on that machine.